**Computer use** is a beta setting in a Claude Team organization's Organization settings > Capabilities. It lets Claude use a user's computer through Claude Desktop. The setting is off by default and is rolling out to organizations gradually. Separately, a device policy for Claude Desktop, set in the organization's device management (MDM) tool, can turn off computer use on managed computers and can disable local MCP servers and desktop extensions.